The `/tasks` command in Claude Code is where you stop a running MCP task, which is a long job that a Model Context Protocol server runs itself. Select the task in the list and press `x`; asking Claude to stop it works too. Claude Code then stops following the task permanently and sends the server a request to cancel it. Cancellation isn't guaranteed, since the server may still finish the job. When the server is disconnected, open `/mcp` and reconnect it before stopping the task, so that the cancel request can be sent.